**A colleague told me that letting Claude answer "I don't know" just makes it less useful. Should I leave that option out of my prompts?**

Keep it in. Explicitly permitting Claude to admit uncertainty is one of the basic techniques for reducing hallucinations, meaning output that is factually wrong or inconsistent with the context you supplied. The effect can be large: this permission alone can drastically reduce false information in Claude's responses.

The permission should be stated outright in the prompt rather than assumed. For example:

```text
Answer the question below. If you're unsure, say "I don't know."
```

It lowers the rate of false statements without bringing it to zero, so critical information still needs validation, especially when a high-stakes decision depends on it.